A URI, an email address, a date, or a date with a time: these are the only four kinds of formatted text an MCP (Model Context Protocol) server can declare for a string field in a form-mode `elicitation/create` request under the 2026-07-28 specification. They are written `"uri"`, `"email"`, `"date"` and `"date-time"`, and they go in the optional `format` field of `StringSchema`. An email field looks like this:

```json
{"type": "string", "format": "email", "description": "Your email address"}
```